**Is there a dedicated outcomes endpoint for downloading what the agent produced? I assumed graded deliverables had their own API.**

Deliverables from an outcome in Claude Managed Agents (beta) use the same mechanism as ordinary session outputs. An outcome is a rubric-graded task, and the agent writes its results to `/mnt/session/outputs/` (a directory that self-hosted sandboxes lack). Wait until the session is idle, then fetch the files via the Files API, passing `scope_id=session.id`.

Watch the header: `files.list` needs the `managed-agents-2026-04-01` header in order to use `scope_id`. The SDK adds that beta header automatically for `client.beta.sessions.*` calls, but listing files is a Files API call, so make sure the header is on that request.